Two requests land on an engineering manager's desk in the same week. IT wants Claude Code itself to start through the company's mandatory launcher, and a developer wants to wrap the commands Claude executes in her repository. Nadia wonders whether one setting serves both.

Claude Code has a separate environment variable for each. For IT, `CLAUDE_CODE_PROCESS_WRAPPER` routes Claude Code's own processes through the launcher, including the background service, agent view sessions and relaunches after an update. It requires v2.1.208 or later and is ignored on Windows, where processes start unwrapped.

For the developer, `CLAUDE_CODE_SHELL_PREFIX` wraps the shell commands Claude runs for the user, such as Bash tool calls, hooks, and the commands that start stdio MCP servers.

Each needs its own script. The first receives separate argv tokens to `exec`, while the second receives one shell-quoted string in `$1` to re-evaluate.